`usage_report`, `cost_report`, `user_usage_report`, and `user_cost_report` are the cost and usage report endpoints under `/v1/organizations/analytics/` in the Claude Enterprise Analytics API. All four are legacy and remain supported. New integrations should use the Usage and Cost Analytics API in their place. The legacy status does not extend to the other endpoints of the Claude Enterprise Analytics API.